An MCP tool definition with no boolean annotations, like the one below, still has an implied description: the tool might change its environment, might do so destructively, is not idempotent and might interact with external entities. This follows from the defaults of the `ToolAnnotations` hints in Model Context Protocol specification 2026-07-28, namely `readOnlyHint: false`, `destructiveHint: true`, `idempotentHint: false` and `openWorldHint: true`. The description may not match the tool's real behavior.

```json
{
  "name": "get_current_time",
  "description": "Returns the current server time",
  "inputSchema": {
    "type": "object",
    "additionalProperties": false
  }
}
```